Validating permissions when a session starts and updating status after the Bash tool has been used are each handled by one command hook in the plugin-structure skill's advanced example, in Anthropic's claude-plugins-official repository. For permissions, the `enterprise-devops` plugin sets a `SessionStart` entry with `"matcher": ".*"` and `"timeout": 20` that runs `bash ${CLAUDE_PLUGIN_ROOT}/hooks/scripts/security/validate-permissions.sh`. For status, it sets a `PostToolUse` entry with `"matcher": "Bash"` and `"timeout": 15` that runs `bash ${CLAUDE_PLUGIN_ROOT}/hooks/scripts/workflow/update-status.sh`.